**Q: I assumed submitting our Linked billing app to Anthropic freezes testing and kicks out our testers. Should we finish QA first?**

Submitting doesn't do that. In the Claude Platform OAuth beta, the app's status becomes **In review**, and your test users (the people allowed to link their organizations before the app is live) keep their connections. You can go on adding and removing test users throughout the review. The same holds if the result is **Not approved**.

To learn the outcome, check the app's page in the Claude Console, which shows the result when the review ends. Anthropic usually also sends it by email to whoever published the app.